"Which customers are we going to lose?" was all Beatriz typed the first time, and she couldn't defend the resulting list to her VP. She runs mid-market accounts and needs ratings she can explain.

A well-built renewal risk audit prompt in Claude Cowork gives her that:

```
Audit my Q3 renewal book. For every account renewing in the next 90 days, score renewal risk red/yellow/green based on product-usage trend, recent sentiment, and open exec commitments. Explain the signal that drove each score, and publish it as an artifact I can share with leadership.
```

Naming the three inputs keeps each score explainable. Asking for the signal behind each score means every red account comes with the reason it is at risk, which she can act on. The artifact gives leadership a single link to open.